Before recommending add-ons to his colleagues, a reference librarian likes to write down exactly what each one can do. He is drafting a short note about a document viewer for Claude and wants to know how many actions it exposes and what they are called.

The answer is on the Claude marketplace listing for PDF Viewer, a demo connector on claude.com. Under the heading "Tools", the listing shows a single entry:

```
display_pdf
```

That one tool matches the connector's stated purpose, which is to be a demo interactive PDF viewer that renders PDFs. His note therefore records one tool, `display_pdf`, along with the limit that the listing states: for security reasons, PDF Viewer renders PDFs only from a limited set of allowed URLs, with arxiv.org given as the example.